**Q: I assumed caching and streaming were safe enough to ship without testing. Do I really need to run my eval for those? And what if general best practice disagrees with a specific technique?**

Run it. No kind of Claude API latency change skips the eval, the test set that measures how well your application performs. That includes request and display settings (prompt caching, streaming, thinking display), even though they aim to leave the model's abilities unchanged. It equally covers loop and output changes, and tradeoffs such as effort or model choice. Caching shows why: moving static content ahead of varying content changes the prompt itself.

As for conflicts, when general advice points one way and a specific method points another, note the disagreement openly and let the eval result settle which one you keep.